A veterinary supply wholesaler's ordering assistant needs to look up current product recalls, and its config file accepts only exact model strings. The developer wants to validate the setting against an allowlist.

These Claude model IDs support the web search tool, which provides real-time web content with cited sources:

- Fable: `claude-fable-5-2`, `claude-fable-5-1`, `claude-fable-5`
- Mythos: `claude-mythos-5-2`, `claude-mythos-5-1`, `claude-mythos-5`, `claude-mythos-preview`
- Opus: `claude-opus-5-6`, `claude-opus-5-5`, `claude-opus-5`, `claude-opus-4-8`, `claude-opus-4-7`, `claude-opus-4-6`, `claude-opus-4-5-20251101`
- Sonnet: `claude-sonnet-5-6`, `claude-sonnet-5-5`, `claude-sonnet-5`, `claude-sonnet-4-6`
- Haiku: `claude-haiku-5-5`, `claude-haiku-4-5-20251001`

Supporting web search is not the same as supporting dynamic filtering, in which Claude runs code to discard irrelevant results; that needs a Claude 4.6 or later model or Claude Mythos Preview, with `web_search_20260209` or later. In place of a hard-coded list, the app can read `capabilities.server_tools.web_search.supported` from the Models API.